The Design plugin for Claude Cowork speeds up design workflows, from exploration to pixel-perfect specs. It covers critique, design system management, UX writing, accessibility audits, research synthesis and dev handoff. Installing it is a suggested setup step for a competitive heuristic audit, in which Claude scores competitor screens against usability heuristics. The step can be skipped: if an admin manages plugins and Design isn't available yet, the audit prompt works without it.